"Customers who apply to Anthropic" is the Enterprise Frontier Safeguards (EFS) path for a platform that Anthropic has told that its end customers apply directly. A platform on this path doesn't receive Anthropic's eligibility list, and it doesn't mark customers as eligible. Two responsibilities rest with each end customer: they must hold their own bucket and key, and they review their own Safety Cases.